A birdwatching app already has a function that builds one Claude request per sighting note. Its developer now has 20,000 notes to tidy up and worries that bulk submission means learning a new request format.

The Message Batches API reuses the existing one. A Message Batch is a list of requests to create a Message, passed in the `requests` parameter when the batch is created. Each list item has two parts: a unique `custom_id` that identifies the request, and a `params` object containing the standard Messages API parameters.

```json
{
  "custom_id": "sighting-1042",
  "params": {
    "model": "claude-opus-5-6",
    "max_tokens": 1024,
    "messages": [
      {"role": "user", "content": "Tidy this note: heron by dock, 6am"}
    ]
  }
}
```

The function's output goes under `params`. A few parameters, such as `stream: true` and `max_tokens: 0`, are not supported in batches.